**Grouped session limit in Claude Code for VS Code**

The grouped session limit in Claude Code's VS Code extension caps how many sessions can sit in groups within one project. Claude Code is Anthropic's agentic coding tool. Release 2.1.334 changed this limit from 1,000 to 10,000 per project. The same changelog entry added a notice, which appears when adding to a group would exceed the limit.